**Where to see Anthropic using your key**

You attached a customer-managed encryption key (CMEK) to a Claude Platform workspace and want evidence that Anthropic is calling it. Wait for the key to take effect, then look on the cloud side. For an Azure Key Vault key, make sure beforehand that a diagnostic setting covers the `AuditEvent` category, since no trail exists otherwise. Anthropic's calls to the key are listed in the cloud provider's audit log.